`workspace_id:` is an argument in the Anthropic Ruby SDK that names the workspace for a Claude API request. It takes an ID of the form `"wrkspc_..."`. An API key that isn't scoped to one workspace must supply it, and it is passed on each `create` call.

```ruby
message = client.messages.create(
  model: :"claude-opus-5-6",
  max_tokens: 16000,
  workspace_id: "wrkspc_...",
  messages: [{ role: "user", content: "What is the capital of France?" }]
)
```